Completeness is the wrong goal when choosing how to speed up a Claude API application. Only some of the possible changes suit any particular project, so a handful, each with its rationale, helps more than a full catalog. If the developer wants to try one idea or has no appetite for another, that preference is enough to alter the list. The underlying method is matching latency levers to workload shape, meaning where the wait occurs.